A developer moving a large catalog to on-demand loading in the Claude API may wonder whether the usage examples written for each tool still reach Claude. They do. When the tool search tool leads Claude to a deferred tool, the API loads the tool's definition and brings the examples in with it. The feature involved is tool use examples, and the field that gets expanded alongside the definition is `input_examples`.